**Where are the real rules in the orchestration mode example? The system prompt says almost nothing.**

Look at the tool definition. In Anthropic's orchestration mode example for the Claude API, the description of the Workflow tool, which runs subtasks as parallel subagents, holds the behavioral contract. It covers four things:

- **Opt-in rule:** the default that governs the tool when the mode is off.
- **Standing consent:** permission to run workflows without asking, valid while the mode is on.
- **Granularity guidance:** how to size the fan-out.
- **Quality patterns:** techniques the model can reach for, namely a verification wave, a completeness critic and multiphase sequencing.

The mid-conversation system messages that toggle the mode stay short and refer back to this description, and the top-level `system` field never changes.